To take the claude.ai option off the Claude Desktop sign-in screen on managed agency devices, an administrator adds a key to the configuration profile that the device management system pushes. That key is `disableDeploymentModeChooser`, and its value is `true`. It can seem redundant, since Claude for Government also delivers this setting, yet a fleet profile must carry it as well. A macOS profile writes it this way:

```xml
<key>disableDeploymentModeChooser</key>
<string>true</string>
```